Step 9 of `rfq-to-quote`, a skill in Anthropic's Claude for Manufacturing plugin, is the hours step. It runs through the `quote-build` skill, so Claude first loads `../quote-build/SKILL.md` and `../quote-build/reference/hours-ladder.md`. The feature path is always used; the CAM (computer-aided manufacturing) path is added where Fusion Manufacturing and plant cutting data exist. The result is setup hours and run minutes for each operation, given as low, expected and high values, each labelled with its basis, and each toolpath is verified by geometry.